**Q: I validate strictly, so my MCP server rejects any `inputResponses` containing keys I never asked for. That's correct, right?**

That is stricter than the guidance. According to Model Context Protocol SEP-2322 (Multi Round-Trip Requests, Final, created 2026-02-03), a server SHOULD treat additional parameters in `inputResponses`, the object in which a client answers the server's input requests, as optional. It SHOULD ignore unexpected information there that it does not recognize or need.

Keep validating that the object is valid and parseable, because protocol errors like malformed JSON should still produce a `JSONRPCErrorResponse`. If the extras arrive in place of data you need, ignore them and request the missing data with a new `InputRequiredResult`. The current MCP specification is authoritative where it differs from this finalized SEP.